**Our policy allows hooks from plugins only. One of my skills defines hooks, and I expected just the hooks to be dropped, but after updating Claude Code its `allowed-tools` seem to be gone too. Bug?**

It's a deliberate change from Claude Code 2.1.304 (October 19, 2026). Under a policy that allows hooks from plugins only, a skill used in the main conversation whose hooks are kept out stopped getting its `allowed-tools` as well. The change applies when three conditions hold together: the plugin-only hook policy is in force, the skill is used in the main conversation, and that skill's hooks are kept out. Your skill's hooks being blocked is what removed its `allowed-tools`.